**Q: Here's a slightly odd one. Claude had finished replying in my Claude Desktop SSH remote session, but one of its background agents was still working when the engine on the host died. Does the app pick that up, or only real turns?**

With Claude Desktop 19.28495.1 or later, and as long as the app stays open, it can pick that up too. If no turn was open but one of Claude's background agents was running when the Claude Code engine ended, the app can start a fresh engine and tell Claude to continue. The limits match those for an interrupted turn with the app open: no check beforehand for commands the old engine left running, and a stop after three continues or 24 hours. In addition, this happens at most once between two of your messages.